**Q: I keep seeing "Docling MCP" in the Claude marketplace. What is it, and does it only work through some hosted service?**

Docling MCP is a plugin listed in the Claude marketplace and made by the Docling team. It is an MCP server whose job is document processing and analysis. It is not limited to a hosted service: the listing says it supports two ways of working, a remote API and local conversion. The listing's own one-line description reads "Docling MCP Server - Document processing and analysis with remote API and local conversion support". The marketplace page, at claude.com/marketplace/plugins/docling-mcp, has an "Add to Claude" button for the plugin.